A translation agency's internal tool calls several Claude models, and its lone maintainer tracks which ones are still usable in a hand-edited wiki table. The table was last touched months ago, and it has no row for Claude Mythos 5.1, which the agency's verified parent organization recently added.

Claude Platform already keeps this list. The "Model deprecations" page at https://platform.claude.com/docs/en/about-claude/model-deprecations covers every Claude model and gives the lifecycle status of each one, meaning where the model currently stands, such as active. The maintainer can replace the wiki table with a link to that page and look up each model there.

Claude Mythos 5.1 (`claude-mythos-5-1`) is among the models covered. Its status is "Active (verification required)": only organizations verified through Anthropic's verification programs can use it. Claude Mythos 5.2 is the current Mythos model.